Tracing a Claude Design project back to the one it came from is possible through the Claude Compliance API, provided it was made by duplicating, remixing, or turning a project into a template. The `design_project_created` entry returned by `GET /v1/compliance/activities` holds the new project in `design_project_id` and its origin in the optional `source_project_id`. Directly created projects leave the origin field unset.